The `/onboarding` skill, part of Anthropic's HR plugin (`human-resources`) in the GitHub repository anthropics/knowledge-work-plugins, recommends assigning each new hire an onboarding buddy. The buddy is someone other than the manager whom the new person can turn to. The skill's tip is headed "Assign a buddy" and gives its reason directly: "Having a go-to person who isn't their manager makes a huge difference."